Mei copied her working code for following a whole agent run live and adapted it to follow one helper agent. She kept the ending `/events/stream` on the URL and now doubts that it is right.

Her doubt is justified. In Claude Managed Agents on Amazon Bedrock, a session thread's events are listed and streamed with these endpoints:

```
GET /anthropic/v1/sessions/{session_id}/threads/{thread_id}/events
GET /anthropic/v1/sessions/{session_id}/threads/{thread_id}/stream
```

The thread stream path ends in `/stream` directly after the `thread_id`. Only the session-level stream ends in `/events/stream`:

```
GET /anthropic/v1/sessions/{session_id}/events/stream
```

Mei should drop `/events` from her thread stream URL and keep it for listing the thread's events. On both thread endpoints, a built-in tool call's result can be a `user.tool_result` or an `agent.tool_result` event, so her handler needs to cover both.